A refused save is what happens when the Security posture page in claude.ai rejects an attestation because of the comment submitted with it. These refusals are independent of role. A member with **Can manage** (a custom role setting that allows attesting) is subject to them, and an **Owner** is subject to them in the same way, so broader access does not exempt a comment.